`deniedModels` arrived in Claude Code 2.1.283 (September 25, 2026) as a managed setting that blocks specific models. It works alongside `availableModels`, the managed list of allowed models, and it wins when the two disagree: a model named in `deniedModels` is blocked even when `availableModels` allows that same model.